A window-cleaning company's crew planner keeps asking Claude to continue until a reply happens to end with a period. Some replies get cut off before the forecast is fetched, and others trigger pointless extra calls. The Claude Messages API already reports where things stand: every response in a tool loop (the back-and-forth in which Claude calls a function and your code returns the result) carries a `stop_reason` field.

```json
"stop_reason": "tool_use"
```

This value means Claude has called a tool, so the code runs it and sends another request with the result.

```json
"stop_reason": "end_turn"
```

This one means the loop is finished. The planner should branch on the field and leave punctuation alone. It also shouldn't treat these two values as the full list, because the API can return other stop reasons.